On one laptop, a language-flashcard builder reaches Claude under a teammate's identity; on another, it uses the project's. The code is identical, and the developer wants a way to predict which credential gets picked.

The Anthropic SDK checks five sources in a fixed order, and the first that yields a credential wins:

1. A constructor argument (API key, access token or credentials), which overrides everything else.
2. `ANTHROPIC_API_KEY` or `ANTHROPIC_AUTH_TOKEN`.
3. `ANTHROPIC_PROFILE`, naming a configuration profile; a missing named profile is an error.
4. The Workload Identity Federation variables: `ANTHROPIC_FEDERATION_RULE_ID`, `ANTHROPIC_ORGANIZATION_ID`, and `ANTHROPIC_IDENTITY_TOKEN` or `ANTHROPIC_IDENTITY_TOKEN_FILE`.
5. The active profile from `<config_dir>/active_config`, falling back to a profile named `default`.

Checking each laptop from the top of this list and stopping at the first match reveals the credential in use. A leftover key at step 2 outranks any profile at step 3 or 5.